**Giving a Claude apps gateway access to a Microsoft Foundry resource**

The identity that a Claude apps gateway runs under needs a role on the Microsoft Foundry resource that its `foundry` upstream points to. That upstream is the `gateway.yaml` entry that sends inference to Foundry, and the grant is made on the resource itself. Either of two roles satisfies this RBAC step: `Foundry User` or `Cognitive Services User`.